**I was going to decode the slide deck from the text that Claude returns. Wrong approach?**

Yes, because the deck comes to you as a separate file download. When the PowerPoint Agent Skill (`pptx`) builds a presentation, the work happens in the code execution container, where the result is saved as a file. What the Claude Messages API response includes is a file reference containing a file ID. You extract that ID and give it to the Files API, which delivers the file. Once `file_id` holds the value from the response, the Python SDK code is:

```python
file_content = client.files.download(file_id=file_id)
file_content.write_to_file("deck.pptx")
```

The ID appears as `file_id` on the `bash_code_execution_output` items inside a `bash_code_execution_tool_result` block.